**Questions and answers: prompting Claude models for long agent tasks**

*Do all Claude models need the same prompt for long-running work?*
Anthropic's general prompting techniques apply across current Claude models unless they name one, but several models have their own guidance. Dedicated guides exist for Claude Fable 5.2, 5.1 and 5, Claude Sonnet 5.6, 5.5 and 5, Claude Opus 5.6, 5.5, 5 and 4.8, and Claude Haiku 5.5. Claude Mythos 5.2, 5.1 and 5 use the Fable guide with the matching number.

*What should I check for an agent loop on Claude Fable 5.1?*
Compared with Claude Fable 5, it differs in tool-call batching in agent loops, passing thinking blocks back unchanged and finishing long tasks. The remaining differences are effort levels, user-facing progress updates, search triggering at low effort, formatting and writing density. The same list holds for Claude Mythos 5.1.

*My harness was built for an older model. Does Claude Fable 5.2 have guidance on that?*
It does. Prompts and harnesses designed for earlier models are a listed topic for Claude Fable 5.2 and Claude Mythos 5.2. So are approvals, code ownership, subagent delegation, caution that builds up, final reports, finishing long tasks, effort calibration, user-facing progress updates and safeguard refusals.

*What changed for research agents on Claude Opus 5.6?*
Research and long agent tasks are among its differences from Claude Opus 5.5, along with effort, progress updates, safeguard refusals, and the detail and length of written work.